**I assumed Anthropic vets each of our customers for EFS and we just forward their names. Is that how approval goes?**

The vetting starts on your side. Where customers must be eligible for Enterprise Frontier Safeguards (EFS, in beta for customer traffic), you check each customer's eligibility on your own systems. You then mark that customer's user profile, the API record that separates their requests from yours and other customers', as eligible. Anthropic takes the last step and approves or declines it. This division doesn't apply on a path with no eligibility requirement. It also doesn't apply if Anthropic told you that your customers apply directly: in that arrangement you neither check nor mark them, and each one holds their own bucket and key.